**Timing, terminal value and price in the DCF Model Builder**

A discounted cash flow (DCF) model values a company by converting future free cash flow (FCF) into today's money at the weighted average cost of capital (WACC). The dcf-model skill in Anthropic's anthropics/financial-services repository directs Claude to assume that cash flows occur mid-year. The first year therefore has a discount period of 0.5, the second 1.5, and the series continues through 2.5, 3.5 and 4.5, with each factor equal to 1 / (1 + WACC)^Period.

Value beyond the forecast is captured as terminal value, and the skill prefers the perpetuity growth method for it:

```
Terminal FCF = Final Year FCF × (1 + Terminal Growth Rate)
Terminal Value = Terminal FCF / (WACC - Terminal Growth Rate)
```

The skill marks one constraint on this formula as critical: terminal growth must be less than WACC, since the value is otherwise infinite. To bring terminal value back to the present, it is divided by (1 + WACC)^Final Period. That exponent reflects timing, and a 5-year model on the mid-year convention uses 4.5.

The discounted pieces then feed a bridge from enterprise value to equity value. Enterprise value is the sum of the present values of projected FCFs and the present value of terminal value. Subtracting net debt, or adding net cash, yields equity value. Dividing by diluted shares outstanding produces the implied price per share, and the implied return is that price divided by the current price, minus 1.